**Comparison: three Unity scenarios and what each links to the session**

The Zoom plugin for Claude, a partner-built plugin in Anthropic's knowledge-work-plugins repository, describes high-level scenarios for the Zoom Video SDK in Unity as part of its `video-sdk` skill. Three of them, the training simulator, the support walkthrough space and the product demo theater, can be compared by who takes part and by what is connected to what.

| Scenario | People named | Setting | Link described |
|---|---|---|---|
| Training simulator with live instructor | An instructor, training cohorts | A simulation environment | Tokenized joins are mapped to training cohorts |
| Support walkthrough space | An agent and a customer | A guided Unity environment | Scene state is tied to session participant roles |
| Product demo theater | A host, an audience | An interactive demo room | Event callbacks drive stage, spotlight and audience states |

For training, the session is led by an instructor and embedded into the simulation. The link concerns entry: a tokenized join is a join made with a token, and those joins correspond to cohorts, the groups being trained.

Support works through co-presence, which means that the agent and the customer are in the same guided environment together. Here the link concerns roles, because the state of the scene is tied to the role that each session participant holds.

A demo theater is under the host's control. Its link concerns events: callbacks, the code that runs in response to events, determine the state of the stage, the spotlight and the audience.